A workspace-authored skill is attached to a Claude Managed Agents (beta) agent with the value `custom` and the `skill_*` ID that creation returned, as in this Python entry for the agent's `skills` array:

```python
{"type": "custom", "skill_id": "skill_01AbCdEfGhIjKlMnOpQrStUv"}
```

A pre-built skill takes `anthropic` and a short name, for example `xlsx`. The category goes in `type` (`Type` in C# and Go), and the identifier goes in `skill_id`, which appears as `SkillID` in C# and Go, `skillID` in PHP, and `skillId` in Java.